# Review Checklist: Virtual Camera Callbacks in the Zoom Meeting SDK for Windows

This checklist applies to a class implementing `IZoomSDKVideoSource`, the interface through which a program sends custom video into a Zoom meeting as a virtual camera. It is drawn from the key patterns in the raw data guide of the Zoom plugin for Claude (`partner-built/zoom-plugin`, anthropics/knowledge-work-plugins).

**Are frames sent from their own thread?** The guide states that threading is required, because sending frames within a callback blocks the SDK. `onStartSend()` should hand the work to a detached thread:

```cpp
void onStartSend() override {
    std::thread([this]() { SendFrames(); }).detach();
}
```

**Does the class read the SDK's suggested video settings?** In `onPropertyChange`, the SDK proposes a resolution and frame rate through a `VideoSourceCapability` value with `width`, `height` and `frame` fields. The guide advises respecting those values so that the frame rate matches the network:

```cpp
void onPropertyChange(IList<VideoSourceCapability>* caps, VideoSourceCapability suggest) override {
    target_width_ = suggest.width;
    target_height_ = suggest.height;
    target_fps_ = suggest.frame;
}
```

**Can sending stop and restart cleanly?** The guide coordinates the callbacks and the worker thread with a boolean named `running_`. A stop request sets it to false, which signals the thread to finish. A start request sets it to true and launches a new detached thread for the send loop:

```cpp
void onStopSend() override {
    running_ = false;  // Signal thread to stop
}

void onStartSend() override {
    running_ = true;   // Signal thread to start
    std::thread([this]() { SendLoop(); }).detach();
}
```